# The development cycle of an MCP server

Building a Model Context Protocol (MCP) server proceeds in two stages, and each stage has its own testing environment.

The first stage is initial development. Here the developer implements the core functionality, adds logging points, and runs basic tests with the MCP Inspector, an interactive testing UI that can invoke a server's tools, prompts, and resources. The second stage is integration testing. The server now runs in the MCP client it is meant for, such as Claude Desktop, while the developer monitors logs and checks how errors are handled.

How a change gets tested depends on where the developer is working. After a configuration change, the MCP client must be restarted. A change to server code also calls for a client restart, and Claude Desktop adds a condition: the app has to be fully quit and reopened, because closing its window is not enough. For quick iteration during development, the MCP Inspector is the recommended tool.

The logging points added in the first stage supply the logs that are monitored in the second, so they deserve a plan. A sound strategy has three parts. Structured logging means consistent formats, included context, timestamps, and tracked request IDs. Error handling means logging stack traces, including error context, tracking error patterns, and monitoring recovery. Performance tracking means logging operation timing, monitoring resource usage, tracking message sizes, and measuring latency.